The link-creating organization in Claude Platform's end-customer flow for zero data retention (ZDR) is the one that makes user profiles and enrollment links for the vendor's customers who apply to Anthropic. It has three requirements: it is on the Claude API, it is set to **Customer use** in the Verification Portal, and it does not have HIPAA readiness. Usually it's the organization that already serves those customers. A vendor with no organization fitting this description asks its account team.